Marta builds dashboards for a regional library system. She has a tool that lets an AI model query the loan catalog, but the application calling it gets back only a paragraph of text and has trouble picking out titles and due dates.

The mcp-builder skill from Anthropic's anthropics/skills GitHub repository addresses outputs directly. The skill guides the creation of MCP (Model Context Protocol) servers, which connect LLMs to external services through tools. For each tool, it advises defining an `outputSchema` where possible for structured data, and using `structuredContent` in tool responses. It notes that `structuredContent` is a TypeScript SDK feature. The stated reason is that this helps clients understand and process tool outputs.

If Marta's server is written in TypeScript, she would declare the shape of a loan record in `outputSchema` and return the records in `structuredContent`.